A front-end developer has placed Zoom Contact Center inside her company's web tool using Smart Embed, one of the Contact Center integration surfaces. Her test page worked when she opened it as a local HTML file, but on the hosted site it fails, and a teammate reports that the login popup finishes while the embedded panel never gets signed in. She wonders whether she has hit something unusual. According to the Contact Center reference in the Zoom plugin, a partner-built Claude plugin, she has not: these are the two common Smart Embed asks it draws from the Developer Forum. One is a login popup that completes while the embed never receives the session. The other is a hosted environment that fails while a local HTML test works. The reference groups both under login and origin problems and starts by checking that the allowed domain configuration exactly matches the production origin.